Rows from the Compliance API's effective organization settings endpoint show the enforced state rather than the last-stored configuration. `sso_provisioning_mode` reports a configured SCIM (System for Cross-domain Identity Management) mode only while directory sync is enabled. `ip_allowlist_enabled` is `true` only while the allowlist is on and has at least one active range. `code_execution_network_egress_enabled` is `false` whenever code execution is off.